**Q: Claude Academy has translated pages, so I figured Claude could search those for me too. Also, how do I narrow results down?**

The Claude Academy connector covers English-language content only. Academy's translated pages aren't searched, so Claude won't find them through the connector.

For narrowing, there are two filters. You can filter by kind, meaning course, lesson, tutorial, or use case. You can also filter by product: Claude, Claude Cowork, Claude Code, the Claude Platform, and the other products that Academy covers. Just say what you want in the prompt. Asking for Academy courses about Claude Code, for instance, names both a kind and a product.